Some back-office questions go further than headline figures and a prior-period change. Staff may ask why a metric moved, which segment caused it, how pace compares with a comparable, how far along a stated goal is, or how sales, traffic, conversion or their equivalents break down. In Anthropic's anthropics/commerce-agents repository, the merchant agent handles these with the skill defined in merchant-agent/skills/performance-insights/SKILL.md, whose frontmatter names it:

```yaml
name: performance-insights
```

If the snapshot's headline numbers and their change from the prior period already settle the question, this skill is not needed.